The Vibe.co connection gives Claude four tools for creatives on the Vibe.co streaming TV platform: `prepare_creative_upload`, `upload_creative`, `list_creatives` and `get_creative_details`. Among its other tools are `query_metrics`, `get_activity_log`, `get_business_rules`, `list_tv_inventory`, `search_locations` and `search_help_center`. Vibe.co's listing on the Claude marketplace shows all ten names in its tool list.